An events engineer is running a virtual conference as several parallel Zoom Video SDK sessions, one per track. He has a Linux bot in the first track and hopes it can send one "break starts now" message that reaches attendees in every track.

That plan will not work with the Zoom Video SDK command channel, the mechanism for sending custom messages between participants. The Linux guide in the Zoom plugin from Anthropic's knowledge-work-plugins repository flags this as important: "Command channel is SESSION-SCOPED. It does NOT span across different sessions." Its limits table repeats the point, giving the scope as same session only. A broadcast such as `sendCommand(nullptr, msg)` therefore reaches participants in the bot's own session, and attendees in the other tracks never see it.